**No stored copy: 404 or empty content on AWS and Google Cloud**

A flagged message with no stored copy can produce two outcomes when read through the Safety Cases API on Claude Platform on AWS or Claude Models on Google Cloud (Anthropic managed): a lasting 404, or a response with no content. Another possible cause of a lasting 404 on these platforms is that you sent the message before message reads became available there.